# Refactoring recipe: giving an Agent Skill a navigable directory

Use this recipe when an Agent Skill's reference files have uninformative names. Claude treats a Skill directory as a filesystem and selects files to read as a task demands, so the layout is part of the Skill's design.

**Starting point**

```text
bigquery-skill/
  SKILL.md          (links to docs\file1.md, docs\file2.md, docs\file3.md)
  docs/
    file1.md
    file2.md
    file3.md
```

**Step 1: Group by domain or feature.** Decide what each file covers. Here the three subjects are revenue metrics, pipeline data and usage analytics.

**Step 2: Rename for content.** A name should reveal what is inside, in the way that `form_validation_rules.md` does and `doc2.md` fails to.

**Step 3: Repair the links.** Update the pointers in `SKILL.md`, the Skill's main file, and replace each backslash with a forward slash. Unix-style paths work across all platforms.

**Result**

```text
bigquery-skill/
  SKILL.md          (overview, points to reference files)
  reference/
    finance.md      (revenue metrics)
    sales.md        (pipeline data)
    product.md      (usage analytics)
```

**Step 4: Test with real requests.** Ask a question about revenue and follow the file accesses. The expected path is short: Claude reads `SKILL.md`, finds the pointer to `reference/finance.md`, and calls bash to read that single file. `sales.md` and `product.md` remain on disk and cost zero context tokens until a later question needs them.

That selective loading is known as progressive disclosure, and the filesystem-based model of Skills is what enables it. If the test shows Claude failing to follow a reference, the link in `SKILL.md` might need to be more explicit or more prominent.